A prefix check that is merely recorded does not act on a mismatch, and that can be the state of a Claude API request that leaves the setting out. The check in question belongs to preserved thinking, where a model like Sonnet 5.5 ties each thinking block to the preceding `system` prompt, `tools` and messages. Since defaults differ across models and across surfaces, omission gives no dependable behavior. The remedy is to always send a chosen value, `"drop_block"` or `"error"`, in `prefix_mismatch_behavior`.